Omitly is a plugin in the Claude marketplace, found at claude.com/marketplace/plugins/omitly. Its listing describes it as free on-device PDF tools for Claude, where "on-device" means the work happens on the user's own machine. The tools cover three kinds of task. They find sensitive content in a PDF, they check whether a redacted PDF still exposes sensitive text, and they handle page operations: merging, splitting, extracting and editing pages.